**Q: Current Voyage AI text embedding lineup? Names and input limits, please.**

The latest generation has five models, and every one of them has a 32,000-token context length:

- `voyage-4-large`, with the best general-purpose and multilingual retrieval quality
- `voyage-4`, which balances quality and efficiency
- `voyage-4-lite`, optimized for latency and cost
- `voyage-code-4`, optimized for code retrieval and agentic coding applications
- `voyage-4-nano`, an open-weight model that you download from Hugging Face and run yourself

The last one is not available through the Atlas Embedding and Reranking API. These models come from Voyage AI by MongoDB, one of the providers that developers on Claude Platform can use, since Anthropic has no embedding model.